End of term at a coding bootcamp brings a chore: one teaching assistant joins the staff building the grading bot, and another leaves. A developer wants both changes to the school's Claude Console organization scripted.

The Admin API handles organization members under `client.organization.users` in the Python SDK. `list` yields each member's `id`, `email` and `role`. `update` sets an organization role, and `remove` takes the member out and returns an object carrying the `id`.

```python
import anthropic

client = anthropic.Anthropic()
members = {u.email: u.id for u in client.organization.users.list(limit=10)}

client.organization.users.update(members["ana@example.com"], role="developer")

removed = client.organization.users.remove(members["li@example.com"])
print(removed.id)
```

The `developer` role can use playground and manage API keys. For Claude Console organizations, the update and remove calls go out with an access token in `ANTHROPIC_AUTH_TOKEN`, and `ANTHROPIC_API_KEY` must be unset, since the SDK sends the key when both exist.